A freelance cloud consultant, Owen, is about to start an agent from freshly cloned code. If he changes nothing, which app will it build, with which model, in which region, and against which repository?

For Anthropic's Long-Horizon Coding Agent Demo, built for AWS re:Invent 2025 and now archived, four of the answers are defaults. `PROJECT_NAME`, which chooses the build plan under `prompts/{name}/`, defaults to `canopy`. `DEFAULT_MODEL`, a Bedrock model ID, defaults to `us.anthropic.claude-opus-4-6-v1`. `AWS_PROFILE`, the AWS CLI profile, defaults to `default`, and `AWS_REGION` to `us-east-1`.

The target repository is handled differently. `GITHUB_REPO`, written as owner/repo, is set in `Makefile.local`, which Owen creates from the example file and then edits:

```bash
cp Makefile.local.example Makefile.local
```

Running `make show-config` displays all current values.